Claude Academy's "AI Fluency: Framework & Foundations" course lists four outcomes for learners who finish it. They should have a framework for thoughtful AI interaction. They should feel confident in choosing when and how to work with AI effectively. They should have practical collaboration skills. Finally, they should be able to evaluate and disseminate AI-assisted work responsibly.